**Is there room for the whole family on Saturday morning?**

A father traveling with his partner and two children has found a museum tour. Their only open time is Saturday before lunch, so a tour that runs on other days or only in the evening is no use to them.

The Civitatis plugin, available in the Claude marketplace for booking tours and activities, can check live availability for an activity. The check works by date and by time slot, and it includes options for adults and children.

He asks about the tour for Saturday and looks at the time slots for that date, along with the adult and child options. Because the availability is live, what he sees reflects current openings. The plugin's tools include check-availability and check-availability-batch.